**Making the case to a skeptical lead**

Tomás, a junior developer at a logistics firm, wants to rewrite the checks in his team's Claude Code plugin as plain-language instructions. His lead asks what they would gain over the scripts that already run.

The hook migration guide in the plugin-dev toolkit (repository anthropics/claude-plugins-official) lists four advantages of prompt-based hooks, where an LLM evaluates written criteria, over command hooks, which execute a script:

1. **Natural language reasoning:** the LLM understands context and intent.
2. **Better edge case handling:** the hook adapts to unexpected scenarios.
3. **No bash scripting required:** it is simpler to write and maintain.
4. **More flexible validation:** it can handle complex logic without coding.

Tomás can present these as the guide's own claims. The same guide also says command hooks still have their place, so the proposal need not remove every script.